**Locating Safety Case responses in a customer's Cloud Storage bucket**

Anthropic reads a customer's responses to Safety Cases from `review-responses/`. In a Google Cloud Storage bucket that the customer holds, that folder has a different parent than general instructions show, and so does `safeguards-data/slab/`. Access granted to reviewers follows the same adjusted path. Tell the customer that in Enterprise Frontier Safeguards (EFS) on Claude Platform, their folders are not under `<organization ID>/` alone but under `<organization ID>/<user profile ID>/`.